**Test plan: boundary cases for a credential client**

This plan covers a wrapper around the credential endpoints of the Claude Tag API (beta, Claude Enterprise organizations only). A Bundle is the container that holds the credentials. Each case pairs the last value inside a limit with the first value outside it.

| Case | Inside the limit | Outside the limit |
| --- | --- | --- |
| A header's `value` (`bearer`) | 8,192 bytes | 8,193 bytes |
| `password` (`basic`) | 8,192 bytes | 8,193 bytes |
| `key` (`gcp_service_account_key`) | 65,536 bytes | 65,537 bytes |
| `private_key` (`oauth2_jwt_bearer`) | 65,536 bytes | 65,537 bytes |
| `jwt_lifetime_seconds`, low end | 1 | 0 |
| `jwt_lifetime_seconds`, high end | 3,600 | 3,601 |

**Expected result for the right-hand column.** The API returns `400` and supplies no error code. The wrapper must handle the missing code without crashing and should point the caller to the field limits. When the API refuses a field in an add request, it stores nothing, so no partial credential needs cleaning up.

**Capacity case.** Simulate a Bundle at 99 credentials and at 100. The add at 99 is within the limit, and the add at 100 returns `400` with `credential_limit_exceeded`. Include credentials that people added in the fixture, since they count toward the 100.

**Classification case.** Feed the error handler three `400` responses: one without a code, one with `credential_limit_exceeded`, and one with `credential_read_only`, which follows an update or delete of a read-only credential. Each needs its own message, because trimming a field helps only the first.